# Worked example: exercising `navigate` without the API

A driver for the beta browser toolset (`browser_toolset_20260801`) in the Anthropic TypeScript SDK can be tried with no request to the API. Build a `BetaToolUseBlock` by hand and pass it to `toolResult()`, which runs the policies and `confirm` as well as the member.

Below, `MyBrowser` subclasses `BetaAbstractBrowserToolset20260801`, `backend` reaches the browser, and `examplePolicy` is your own URL policy that throws for hosts outside its list.

```ts
const browser = new MyBrowser(backend, {
  urlPolicy: examplePolicy(['example.com']),
  confirm: () => true,
});
try {
  const result = await browser.toolResult({
    type: 'tool_use', id: 'toolu_1', toolset_name: 'browser',
    name: 'navigate', input: { url: 'example.com' },
  });
  console.log(result);
} finally {
  await browser.close();
}
```

The call passes three stages. First, `urlPolicy`, a `(ctx, url) => void` check, sees the address. An exception refuses the call, and without a policy `navigate` goes unchecked. Second, `confirm`, a `(ctx) => boolean` asked before every call, must answer `true`. Third, the driver receives `example.com` exactly as written and should add `https://`, reading it the same way the policy did.

Useful variations follow from those stages:

- Send `back`, `forward` or `reload`, which `navigate` also receives.
- Send `javascript:`, `view-source:`, `data:` and `file:` addresses to check that unwanted schemes are refused.
- Make `confirm` return `false` or throw. Both refuse, and a thrown `ToolError` supplies the wording. With `confirm` unset, nothing is asked.
- Force a backend failure and read the error text. In a real run the model would see it unredacted and the run would continue, so it must be a fixed phrase without paths or URLs, never `String(err)`. The same holds for `download_failed.error`.

A `ToolsetUsageError` points to a mistake in your code or options. It propagates and would stop a run.